Automation that runs on a server with no user interaction obtains a Zoom access token from an account ID, a client ID and a client secret. It sends a POST to `https://zoom.us/oauth/token` with `grant_type=account_credentials` and the account ID as query parameters:

```bash
curl -X POST "https://zoom.us/oauth/token?grant_type=account_credentials&account_id={accountId}" \
  -H "Authorization: Basic {base64(clientId:clientSecret)}"
```

The partner-built Zoom plugin's authentication reference, part of Anthropic's knowledge-work-plugins GitHub repository, documents this call under Server-to-Server OAuth.